**Split ruling on unreachable code**

The run1-toml difference report in Anthropic's code-migration-kit-with-claude-code gave a split ruling on two pieces of code that Translation B, the scratch-baseline TypeScript port of toml 0.10.2's encoder, removed as unreachable. The `u`-prefix strip (row 9) was genuinely dead and harmless to delete, so keeping and removing it were "both defensible", against a rulebook S0 ban on deletion that the report called too blunt. The flatten loop in `TomlArraySeparatorEncoder` (row 10) was a live extension point for subclasses. Removing it forecloses behavior Python permits, and the verdict there was "rulebook right".